**My cron job preloads Claude's prompt cache every quarter hour. Often enough?**

Not with the default cache. An entry written by a pre-warm request (`max_tokens: 0` in the Messages API) has the same time to live as any other cache entry, and the default is 5 minutes. On a 15-minute schedule with no other traffic, the entry expires between runs.

You have two fixes. To stay on the 5-minute cache, send a new pre-warm request at least every 5 minutes. When the gaps between user requests are longer than that, switch to the 1-hour cache duration (`"ttl": "1h"`) instead. A pre-warm that finds the prefix uncached incurs a cache write charge, which you can see in `usage.cache_creation_input_tokens`.